**Tracking a group's use of its pooled budget in the Claude apps gateway**

When a whole group shares a single monthly budget in the Claude apps gateway, the gateway keeps a figure in cents for what the group has spent against it each month. By default these figures are kept for 13 months, a window that admins set with `admin.spend_retention_months` and that an hourly sweep enforces. Gateways at v2.1.316 or later store this data in the `pooled_spend` table.